**Q: I'm new to self-hosted Claude Managed Agents. What values can `inference.provider` take, and how do I get access in the first place?**

The inference provider is whatever answers your server's model calls, and `inference.provider` names it. There are five values:

- `anthropic`, meaning the Claude API
- `bedrock`
- `vertex`
- `foundry` (Microsoft Foundry)
- `gateway`, meaning your own model gateway

The `gateway` option comes with an additional `format` setting, and that format matters: several features, such as web tools, work through a gateway only when it uses the `anthropic-messages` format.

For access to self-hosted Claude Managed Agents, ask your Anthropic account team. If your Claude Console organization has already been granted access, sign in to the Claude Console and switch to that organization.